**Q: Our organization uses customer-managed encryption keys. Can we rely on `strict: true` to get valid tool input from Claude Fable 5.2?**

Not in that setup. For an organization with customer-managed encryption keys, Claude Fable 5.2 offers neither strict tool use (`strict: true`, which makes a tool call match its schema) nor JSON outputs. Forcing the call isn't an alternative, because Claude Fable 5.2 returns a 400 error for `tool_choice` of `{type: "any"}` or `{type: "tool", ...}`.

Leave `tool_choice` at `{type: "auto"}`, write an explicit instruction that names the tool you want called, and omit `strict` from the tool definition. Your own code then validates the tool input against what you expect before acting on it.